`Anthropic\Lib\Middleware\RefusalFallbackMiddleware` stands in for the Claude API's server-side `fallbacks` parameter when the provider serving Claude has no server-side support for it. With the middleware in place, the Anthropic PHP SDK itself retries refused `->beta->messages` calls on a fallback model, so the application holds no retry logic of its own.

```php
use Anthropic\Lib\Middleware\RefusalFallbackMiddleware;

$middleware = new RefusalFallbackMiddleware([['model' => 'claude-opus-4-8']]);
```

The model string has to be that provider's model ID. Two clients are exceptions: with `MantleClient` (Amazon Bedrock) or `Foundry\Client` (Microsoft Foundry), the developer writes the retry.